**Order of operations for a new workspace and a restricted key**

*Our AWS KMS key for Claude only allows listed workspaces. I'm spinning up a workspace for a new team and planned to attach the key at creation, then update the AWS policy afterward. Any problem with that?*

Reverse the order. When an AWS KMS customer-managed encryption key (CMEK) is limited to specific Claude workspaces, the workspace's compartment ID, the identifier that the policy uses for it, has to be in the key policy before you attach the key to that workspace. For a brand-new workspace, the sequence is:

1. Create the workspace without the key.
2. Copy its compartment ID and add it to the key policy.
3. Attach the key to the workspace.

For an existing workspace, skip the first step: update the policy, then attach the key.